Real call transcripts, AI-generated summaries, MEDDIC scores (MEDDIC being a sales qualification method) and CRM (customer relationship management) data are the four kinds of grounding that one Claude marketplace listing names for answers about sales conversations, deals and pipeline. The claim belongs to the listing for Sybill, which says that users can ask anything on those topics after they connect Sybill to Claude.